A caterer watches an agent price out a menu for 200 guests, then gets a call: the event is now a 40-person lunch. The planning app has no way to change course, so the caterer waits for the wrong job to finish.

Claude Managed Agents (beta) handles this with two events. A `user.interrupt` stops the running agent, and a `user.message` after it gives the new direction. Both fit in one Python call:

```python
client.beta.sessions.events.send(
    session.id,
    events=[
        {"type": "user.interrupt"},
        {
            "type": "user.message",
            "content": [
                {"type": "text", "text": "Instead, price a lunch for 40 guests."},
            ],
        },
    ],
)
```

The call returns as soon as the events are queued, which is not the moment the interrupt takes effect. Follow the event stream to see it land: the `user.interrupt` event appears there once the agent applies it, and the next turn begins with the lunch request.